**Review checklist for a finished S&P Global tear sheet**

These checks come from the formatting rules of the tear-sheet skill in the S&P Global plugin, hosted in Anthropic's anthropics/financial-services GitHub repository. They apply to the Word document the skill produces for a single company.

**Figures**
- Amounts are in USD millions, or in billions to one decimal if the company's revenue is above $50B.
- Column headers state the unit, for example "Revenue ($M)", and cells show comma-separated numbers without dollar signs.
- Periods read FY2022, FY2023 or FY2024 in style, with no FY-1 or FY-2 labels.
- A negative appears in parentheses, such as (2.3%), and every percentage has one decimal place.

**Bullets**
- Only the • character is used, with no -, ▸ or numbered lists in any tear sheet type.
- Earnings Highlights, Strategic Fit, Integration Considerations and Conversation Starters, which hold interpretive content, have a hanging indent and a left indent of 360 DXA, equal to 0.25".
- Informational bullets in relationship sections are indented 180 DXA and do not hang.

**Footer**
- The attribution and disclaimer sit in the real document footer, repeated on each page, and not as inline text at the bottom.
- There are exactly two centered lines in 7pt italic #666666.
- Line one reads "Data: S&P Capital IQ via Kensho | Analysis: AI-generated | [Month Day, Year]".
- Line two reads "For informational purposes only. Not investment advice."
- Tear sheets on the same company for different audiences use identical footer wording, and none omits it.